An airport ground-handling company finds packaged Claude procedures labelled "bags", "Turnaround_NEW" and "deicing stuff", scattered among teams with no list of what exists.

Two organizational habits bring order to Agent Skills, the directories of `SKILL.md` and bundled files behind those procedures. One is naming conventions applied consistently across the whole organization, producing names in the style of `formatting-sales-reports` or `updating-crm-records`. The other is an internal registry, which the company maintains itself, with five fields per Skill:

- **Purpose:** the workflow it supports
- **Owner:** the team or person who maintains it
- **Version:** the one currently deployed
- **Dependencies:** required MCP servers, packages or external services
- **Evaluation status:** date and results of the last evaluation

A natural moment to document a Skill in the registry is deployment, when it is uploaded through the Skills API.